**What is "Midnight Galaxy" in Anthropic's skills repo?**

Midnight Galaxy is one of the themes in the theme-factory skill of Anthropic's anthropics/skills repository on GitHub. Its definition lives in the file `skills/theme-factory/themes/midnight-galaxy.md`. Skills, as the repository's README explains them, are folders of instructions, scripts and resources that Claude loads dynamically to perform better on specialized tasks. The theme file describes Midnight Galaxy as "A dramatic and cosmic theme with deep purples and mystical tones for impactful presentations." After that description, the file sets out a color palette, a pair of fonts and a list of settings that the theme suits best.